**Sizing up a connector before rolling it out**

Farid, an IT administrator, is asked to summarize for his team how many actions a new employment-data link offers an AI tool and how those actions are named. The link is Remote MCP, the connector from Remote, a company that operates global employment.

Its listing in the Claude marketplace on claude.com names 24 tools, and every name begins with either `get_` or `list_`. A few examples show the two patterns:

```
get_payroll_calendar
get_home_address
list_employee_holidays
list_contractor_invoices
```

For his summary, Farid can give the count of 24 and the two prefixes. He can also note the areas the names span: personal and banking details, payroll, time off and calendars, expenses, contractor invoices, career goals and feedback, and documents. The same listing carries an "Add to Claude" option for adding the Remote connector.